**Worked example: taking a Claude Code plugin from warnings to a strict CI pass**

A team maintains a Claude Code plugin in `./my-plugin` and wants CI to reject anything that the validator flags. Its manifest, `.claude-plugin/plugin.json`, starts like this:

```json
{
  "name": "deploy-tools",
  "description": "Deployment commands, a review agent, and a status monitor",
  "author": { "name": "Example Team" },
  "notes": "internal build"
}
```

The plugin's `.mcp.json` also declares a remote MCP server that uses an `http://` URL on a non-loopback host and has a token typed directly into a header value.

Running `claude plugin validate ./my-plugin` gives `Validation passed with warnings`. The manifest loads, but several things are flagged:

1. **`notes` is not a recognized top-level field.** Claude Code strips it and loads the plugin anyway. The validator issues a warning for every such field.
2. **`version` is missing.** An absent `description` or `author` would be flagged in the same way, and so would a `name` that isn't kebab-case.
3. **The server URL.** On Claude Code v2.1.281 or later, an `http://` or `ws://` URL to a non-loopback host draws a warning.
4. **The header.** From that same version, a header value resembling a literal credential is also a warning.

For CI, the team adds the flag that converts warnings into failures:

```bash
claude plugin validate ./my-plugin --strict
```

The job now fails until the warnings are cleared. The team deletes `notes`, adds `"version": "1.2.0"`, replaces the `http://` URL, and takes the literal token out of the header.